**Code review: a workspace rate limit audit script**

The pull request audits one workspace through Claude Platform's Rate Limits API with the Python SDK. An override is a limit stored on the workspace in place of the organization's value.

```python
client = anthropic.Anthropic()

for group_type in ["model_group", "batch", "files"]:
    entries = list(client.organization.workspaces.rate_limits.list(
        "wrkspc_01JwQvzr7rXLA5AGx3HKfFUJ",
        group_type=group_type,
    ))
    if not entries:
        print(f"{group_type}: unlimited")
```

**The filter is valid.** The workspace list endpoint takes `group_type`, as the organization one does. Its six accepted values are `model_group`, `batch`, `token_count`, `files`, `skills` and `web_search`. The loop skips `web_search`, so consider adding it.

**"Unlimited" is the wrong conclusion.** Without extra parameters, this endpoint reports only overrides. An empty result for `batch` means the workspace inherits the organization's batch limits. Pass `include_inherited=True`, or look at the organization endpoint. With inherited values included, a group is left out only if it doesn't apply to this workspace or has no organization limit.

**Drop `files`.** That value is accepted but always yields an empty `data` list, and so do `token_count` and `skills`. Neither list endpoint exposes the limits of the Files API, the Token Counting API or the Skills API.

**Pagination is fine as written.** No `limit` is sent, so the response carries every remaining entry with `next_page` as `null`. Anyone porting this to raw HTTP with a `limit` (1 to 1,000) must pass each `next_page` cursor back as `page`, keep the same filters, and loop.

Revised version:

```python
for group_type in ["model_group", "batch", "web_search"]:
    for entry in client.organization.workspaces.rate_limits.list(
        "wrkspc_01JwQvzr7rXLA5AGx3HKfFUJ",
        group_type=group_type,
        include_inherited=True,
    ):
        for limit in entry.limits:
            print(entry.group.type, limit.type, limit.value, limit.source.type)
```